**Q: We'd like Claude in Slack to call one of our services with authentication. What does adding a credential to a Claude Tag Bundle actually do?**

Create Bundle Credential, in the Claude Tag beta API, adds a credential to a Bundle, which is a set of grants attached to Slack channels or workspaces:

```
POST /v1/organizations/claude_tag/bundles/{bundle_id}/credentials
```

Sessions that use the Bundle can then reach the credential's hosts and paths with any HTTP method, and Claude Tag adds the credential to those requests.

One limit depends on the environment. In an Anthropic-hosted environment, this does not apply to Claude's fetch tool, and it does not apply to API requests and Git operations on GitHub.